`voyage-2` is a text embedding model from Voyage AI. The Claude Cookbooks embeddings guide calls it the "Latest base (generalist) embedding model with the best retrieval quality." According to the same guide, it achieves state-of-the-art performance across domains and retains high efficiency. "Latest" reflects Voyage's lineup at the time the guide was written.